Seven Opus models make up the largest group that can be traced: `claude-opus-4-5-20251101`, `claude-opus-4-6`, `claude-opus-4-7`, `claude-opus-4-8`, `claude-opus-5`, `claude-opus-5-5`, and `claude-opus-5-6`. Mythos adds `claude-mythos-preview`, `claude-mythos-5`, `claude-mythos-5-1`, and `claude-mythos-5-2`. Sonnet contributes `claude-sonnet-4-6`, `claude-sonnet-5`, `claude-sonnet-5-5`, and `claude-sonnet-5-6`. From Fable come `claude-fable-5`, `claude-fable-5-1`, and `claude-fable-5-2`, and from Haiku `claude-haiku-4-5-20251001` and `claude-haiku-5-5`. These twenty are the supported models for OpenTelemetry tracing, a stable Claude Platform feature.